**I figured the compartment allowlist covers every KMS action in the sample CMEK policy for Claude Platform on AWS. A reviewer says describe calls slip past it. Who's right?**

Your reviewer. In the sample customer-managed encryption key (CMEK) policy, the compartment ID list under `StringEquals` appears only in the statement for `kms:Encrypt`, `kms:Decrypt` and `kms:GenerateDataKey`. The `kms:DescribeKey` statement carries just the `ArnLike` condition, which matches any workspace in your AWS account.

To restrict describe calls as well, change the `aws:SourceArn` value in both service principal statements to a JSON array of full workspace ARNs:

```json
"ArnLike": {
  "aws:SourceArn": [
    "arn:aws:aws-external-anthropic:<REGION>:<AWS_ACCOUNT_ID>:workspace/<WORKSPACE_ID>"
  ]
}
```

`<WORKSPACE_ID>` is the ID beginning with `wrkspc_`. Include each workspace that already has the key attached. With the arrays in place, `StringEquals` is optional.